**What a Python notebook needs before sending images to Claude**

Experimenting with images in a notebook takes a way to encode files, a way to call Claude, and a way to display the picture being tested. `base64` handles the encoding, `Anthropic` from the `anthropic` package (the Anthropic Python SDK) provides the client, and `Image` from `IPython.display` shows the file. After `%pip install anthropic IPython`, these lines finish the preparation:

```python
import base64
from anthropic import Anthropic
from IPython.display import Image

client = Anthropic()
MODEL_NAME = "claude-opus-5-5"
```

This is the setup used by "Best practices for using vision with Claude," the Claude Cookbook notebook published on May 8, 2024.